**Briefing: signing a Claude Enterprise member out through the Admin API**

Anthropic's Claude changelog carried an entry dated Nov 5, 2026, titled "Sign a member out of Claude by API." It announced a new endpoint in the Admin API for Claude Enterprise organizations. With this endpoint, one API call is enough to sign a member of the organization out of Claude.

*The request.* The call uses the POST method, and the `{user_id}` placeholder in the path stands for the member being signed out:

```
POST /v1/organizations/users/{user_id}/sign_out
```

*Status.* The changelog labels the feature as beta. Requests to the endpoint need the `admin-user-sign-out-2026-10-08` header. The date inside that header name, 2026-10-08, differs from the Nov 5, 2026 date of the announcement, so the string should be copied exactly as written.

*Effect on membership.* Signing a member out and removing a member are different actions, and this endpoint performs only the first. The person remains part of the Claude Enterprise organization after the call. Anthropic also states that the member can sign in again right away, which means the call is not a lockout.

*Who it applies to.* The changelog entry lists Claude as the product and Enterprise as the account type.